Work for your container is pulled by your side, never pushed in by Anthropic, when a Claude Managed Agents environment has `config.type: "self_hosted"` and tools execute on infrastructure you control. Anthropic keeps a work queue and does not dial into your network to deliver from it. Your worker process instead long-polls that queue over connections that it opens itself, a model described as outbound-only connectivity.